A designer at an ad agency wants to know whether two campaign posters belong together. Her colleague's Python script asks Claude on Amazon Bedrock to describe each poster separately, and she compares the descriptions herself. That detour is unnecessary, because one message can carry several images. Adding multiple image parts lets Claude analyze relationships between the images, compare them, or answer questions that need more than one visual input.

```python
add_user_message(messages, [
    {"image": {"format": "png", "source": {"bytes": first_bytes}}},
    {"image": {"format": "png", "source": {"bytes": second_bytes}}},
    {"text": "Is there a common theme between both images?"}
])
```

`first_bytes` and `second_bytes` hold the two files, read in binary mode, and `add_user_message` is a helper from the Claude Academy course "Claude with Amazon Bedrock". That course gives a limit of 20 images across all messages in a single request.